**Cowork on my Chromebook's Linux environment says the kernel doesn't include the virtualization support it needs. Which module do I install?**

There isn't one to install, and the message says as much: the missing support can't be added manually. Cowork is the part of the Claude desktop app (beta on Linux) that runs longer agentic work in a virtual machine, and it needs the device `/dev/vhost-vsock`. This particular report appears when two things are true together: `/dev/vhost-vsock` is missing, and the running kernel has no module directory under `/lib/modules`. That combination is common on ChromeOS, which matches your case, and in container-based Linux environments too.